An operations lead named Marcus wants to know whenever Claude's work in Slack gets cut off. His plan is to search the workspace each morning for the words "I lost my connection" and treat an empty result as proof that nothing was interrupted.

The search won't cover everything. Claude Tag, which is Claude working in Slack, posts a disconnect message when the sandbox machine running a thread's session stops partway through a turn, but it posts one only in a thread where you're working with Claude. Direct-message threads count. Claude doesn't post a disconnect message in a channel it's only watching, and it doesn't post one from a routine. Marcus's search, which should also include the other opening, "I got disconnected partway through and may not have finished", can therefore find messages only in threads where someone was working with Claude.